**A hook that works everywhere except in project threads**

Lena, a data engineer, committed a hook, some permission rules, and an `env` block to her pipeline repository's `.claude/settings.json`, the shared settings file for Claude Code. They work on her machine. After she starts a cloud thread inside a project, the hook never fires and the variables are missing. She assumes the project holds too many repositories and trims it to one, which changes nothing.

This is how Claude Code treats a cloud thread in a project: the permission rules, hooks, and `env` values in a repository's `.claude/settings.json` don't apply at all. The repository count is irrelevant, so a project with one repository behaves like a project with five.

Editing the committed file won't fix these three kinds of setting for her threads. The general route for changing a cloud session's setting is an environment variable set on the cloud environment.